Shareable prompts in the Anthropic Console give an organization a centralized way to develop, refine, and standardize its prompts. Team members can open a shared library of prompts and collaborate on what it holds. Anthropic says this arrangement makes it easier to establish best practices and to ensure consistent quality across all of an organization's Claude-powered applications.